**Q: Our company swapped its Claude Code plugin marketplace for a new one with the same name. What happened to the data my old plugins had stored?**

Claude Code moved it aside. When your organization replaces a marketplace with one of the same name, the data directories of plugins from the old marketplace go to `~/.claude/plugins/data/.set-aside/`.

They are still subject to the automatic cleanup governed by the `cleanupPeriodDays` retention setting, with two particular rules. Age is counted from the day Claude Code moved the directories, and a shorter `cleanupPeriodDays` value in project settings doesn't apply to them. If you want to keep one, move it out of `.set-aside/` to another location before the cleanup sweep deletes it.